**List Service Account Workspace Members and the default workspace**

List Service Account Workspace Members, a beta organization endpoint of the Claude API, does not include the implicit default-workspace membership in its list. A caller of `GET /v1/organizations/workspaces/{workspace_id}/service_accounts` should therefore not expect that membership in the `data` array. It is one of two exclusions; the other covers memberships of archived service accounts.